Someone who wants to manage Postgres branches, schemas, and data in Xata by way of Claude can find a plugin for that purpose in the Claude marketplace. The same plugin also handles Xata projects and platform resources, and according to its listing it does this through the Xata MCP server. The plugin is named Xata, and its marketplace page carries an "Add to Claude" link.